A high-school student training for a national contest writes up her solution the way she found it: an attempted substitution, a dead end, then the observation that finally worked. Her coach says the page reads like a diary. The presentation guide of the math-olympiad skill, in Anthropic's claude-plugins-official repository, has a name for this, "discovery-order exposition", and gives the example "First I tried X, which led me to notice Y…". Its reason is short: the reader doesn't care about the path. The fix it prescribes is to state Y. For the student, that means deleting the account of the failed substitution and opening directly with the observation that the proof uses.